A ski resort's trip concierge needs new wording about lift-pass bundles, and the developer is nervous. Dozens of guests are mid-conversation, and the agent's ID is hard-coded in three services. Will an edit disturb live chats or force a redeploy?

Claude Managed Agents (beta) keeps versions under one stable agent ID. A call to `agents.update()` that changes the agent makes a new version with the same ID, so the three services keep pointing at the right agent. New sessions that pin no version use the new one. Sessions already created keep the version they started with, so the guests mid-conversation continue under the old wording.

To see the new bundle text, the developer creates a fresh session rather than testing in an old one. Any service that pins a version number in its code needs that number changed to the new version.